One set of setup and run hours serves two lines of a quote: the hours used for labor are reused for machine time, and they are not estimated again. Those hours, with their ladder rung cited, are multiplied by a rate that covers what it costs to own the machine, and the rate shows where it came from. The result is the machine and burden line of the cost buildup in `quote-build`, part of Anthropic's Claude for Manufacturing plugin.